**Q: We're planning OpenTelemetry export for our Anthropic organization. I assume each workspace owns its own telemetry destination and sends spans to that one only. Right?**

No, on both counts. A telemetry destination, the OTLP/HTTP endpoint and settings that spans are exported to, belongs to an organization and not to a workspace. Each destination covers some of the organization's workspaces, and a workspace's spans go to every enabled destination that covers it. If two enabled destinations both cover the same workspace, that workspace's spans go to both. In Anthropic's Terraform provider (public beta), the `anthropic_telemetry_destination` data source shows this coverage in its `workspaces` attribute and shows whether the destination receives deliveries in `state`.